**I assumed a Claude Code mod's `Image` can only ever show its alt text inside tmux. Is that still true?**

No. It did show only its `alt` text there before, but Claude Code 2.1.310 improved a mod's `Image` so that it draws inside tmux under certain conditions.

Two tmux options must be on: `allow-passthrough` and `focus-events`. The terminals named for this improvement are kitty, Ghostty, and iTerm2 3.5+ with fullscreen rendering. With those tmux options enabled in one of those setups, version 2.1.310 draws the image where earlier versions displayed only the `alt` text.